A public library's search kiosk answers patrons through the Claude API, looking up the catalog with a tool along the way. The developer hopes that a cleverer phrasing of the instructions will halve the wait, since the model and effort level are already fixed.

Prompt wording has limited reach as a latency lever. It can shorten some parts of the wait and leaves others where they are. `/claude-api latency-optimize` handles wording under its Output tokens lever, one of the categories of change it uses, and its first answer is specific to the code: here is where wording helps, and here is where it can't.

For the kiosk, that means learning where the time goes before counting on a rewrite. The workflow then offers `/claude-api hillclimb` with the goal "Cut latency" once, to try wordings against the project's eval. With no runnable eval, the missing eval is raised first.